**We already have an eval for our Claude API agent. Can it tell us whether losing thinking blocks affects our results?**

It can, through the `claude-api` skill in Claude Code. Under preserved thinking, a `thinking` block stops being valid when the `system` prompt, `tools`, or messages before it change, and `/claude-api preserved-thinking-migration` finds and fixes code that makes those changes. When the project includes an eval, the subcommand adds a comparison between two conditions: with `thinking` blocks dropped and without them dropped. It compares both scores and token usage. This comparison depends on having an eval and comes on top of the five regular steps, which are Scope, Find, Measure, Fix, and Report.